**When a transient 429 no longer fails the turn**

Subscribers who hit a transient server rate-limit error, a 429 that has nothing to do with their own usage limit, stopped losing the turn in Claude Code 2.1.199, because the request is retried automatically with backoff. Higher retry counts also became possible in that release. A default of 300 retries for non-capacity transient errors, and removal of the cap of 15 on `CLAUDE_CODE_MAX_RETRIES`, both come from `CLAUDE_CODE_RETRY_WATCHDOG`.